Chartography is Surge AI's 100-question chart-reading set, which Anthropic ran with tools on Claude Managed Agents and graded with Claude Sonnet 4.6 in place of the reference judge. Those scores compare only among Anthropic's own configurations. They do not compare to the published leaderboard, nor to the Claude Opus 5.5 system card, which uses a different grader and `max` effort. Spreads between runs reached up to 10 points.